A maintenance lead asks why a spindle fault diagnosis didn't mention the ticket opened this morning. The plant's CMMS, its maintenance management system, has no live custom connector in Claude for Manufacturing. Without one, `breakdown-diagnosis` loses live asset records, open tickets and the current PM plan, and reads history from the maintenance export instead.

The missing connector affects other skills too. `daily-production-report` loses its "maintenance work orders in progress" line; it fills that line from the maintenance export where one exists, and otherwise omits it and says so. The remaining CMMS consumers, `breakdown-to-next-report`, `morning-plant-pulse`, `data-consolidate` and `root-cause-capa`, read maintenance from the export and name it export-sourced in the freshness banner. Limble is the plugin's worked example of a custom CMMS connector.